A per-model spending breakdown built on the Claude Enterprise Analytics API needs one bucket for cost and usage that no model accounts for, such as code execution or certain flat fees. Grouping the report by `model` puts these items in rows with `model: null`, sometimes alongside `context_window: null`. Some of the rows from before November 1, 2026 (UTC) use the string `"no-model"`, so the breakdown should send both values to that one bucket:

```python
unattributed = row["model"] in (None, "no-model")
```